The board-minutes skill in Anthropic's corporate-legal plugin treats three kinds of output as work product: its drafting notes, its placeholder flags and its review checklist. Claude is told to prepend the work-product header to each of them. The header text comes from `## Outputs` in `~/.claude/plugins/config/claude-for-legal/corporate-legal/CLAUDE.md`, and it differs by user role, which is recorded under `## Who's using this`. The skill shows its position with this placeholder:

```
[WORK-PRODUCT HEADER — per plugin config ## Outputs — differs by role; see `## Who's using this`]
```